Priya, product counsel at a logistics software company, is preparing a pre-launch memo. Her legal database returns almost nothing on how a regulator has enforced one rule, and she worries that her AI assistant will quietly patch the hole from memory.

The launch-review skill in the product-legal plugin, part of Anthropic's claude-for-legal GitHub repository, has a rule for this called "No silent supplement." It applies when a query to the configured legal research tool (Westlaw, CourtListener, regulator sites or a firm platform) returns few or no results for a regime, enforcement precedent or regulator guidance. The skill tells Claude to report what was found and stop. Claude is not to fill the gap from web search or model knowledge without asking first, because the skill leaves the acceptance of lower-confidence sources to a lawyer. Priya is asked how she wants to proceed.